**Q: What's the bare minimum I need to make an Agent Skill? Scripts, a config file, a build step?**

You need a folder with one file in it, named `SKILL.md`. That is the definition of an Agent Skill: a folder containing a `SKILL.md` file. A working skill can consist of that file alone.

Take `roll-dice`, an example skill that lets an agent roll dice using a random number generator. In a VS Code project, the whole skill is this:

```
.agents/skills/roll-dice/SKILL.md
```

The file is under 20 lines long. It holds a `name` that identifies the skill, a `description` that tells the agent when to use it, and a short body of instructions for generating a random number with a terminal command. Nothing else is in the folder, and the skill works.